Processes, integrations, and validation layers have to be built around AI before it becomes usable in a financial institution's real workflows, and doing so takes time and effort. This was the advice for institutions new to AI from Rogo's Head of Product, Strib Walker, in an Anthropic customer Q&A. He granted that strong underlying intelligence matters while putting the emphasis on effective operationalization.